# Code review: rebuilding a `content_block_location` citation

The change under review handles citations for an app on the Claude Messages API. It is plain Python working on a citation object of type `content_block_location`, where `blocks` is the list of text strings from the cited source's `content` array.

```python
def cited_blocks(blocks, citation):
    start = citation["start_block_index"]
    end = citation["end_block_index"]
    return blocks[start:end + 1]
```

**Off-by-one in the slice.** `start_block_index` is 0-based, and `end_block_index` is exclusive and always greater than the start. A citation of one block has `end_block_index = start_block_index + 1`, so `end + 1` pulls in a block that was never cited. Use `blocks[start:end]`.

**No substring search is needed.** For this citation type, `cited_text` always equals `content[start_block_index:end_block_index]` joined together. The text block is the smallest unit that can be cited, so the value is never a fragment of a single block. Highlight whole blocks.

**Keeping `cited_text` in the history costs no tokens.** It doesn't count toward output tokens, and it doesn't count toward input tokens when sent back in later turns.

**Branch on `type` first.** All five citation types carry `cited_text`, but their location fields differ:

- `char_location`: `start_char_index`, `end_char_index`
- `page_location`: `start_page_number` (minimum 1), `end_page_number`
- `content_block_location`: `start_block_index`, `end_block_index`
- `web_search_result_location`: `encrypted_index`, `title`, `url`
- `search_result_location`: `search_result_index`, `source`, `title`, `start_block_index`, `end_block_index`

`document_index` and `document_title` exist on the first three types, so lookup code shouldn't expect them on the two search types.